**My notes say "self-hosted + Legacy ZDR = exempt from the Managed Agents data handling limits." Does that exemption include HIPAA?**

No, and the note needs narrowing. In Claude Managed Agents (beta, on the Claude API and Claude Platform on AWS), zero data retention (ZDR) and HIPAA are separate items. The ZDR item is "Not eligible" with an exception for self-hosted Managed Agents under Legacy ZDR. That exception is about ZDR and nothing else.

The HIPAA item is also "Not eligible", but it states no exception and applies to all Managed Agents sub-features, prebuilt self-hosted workers included. A self-hosted deployment under Legacy ZDR remains ineligible for HIPAA. A more accurate note would read: "self-hosted + Legacy ZDR = ZDR exception only; HIPAA not eligible."